# Design Note: The Two Layers of MCP

**Purpose.** This note helps a team building on the Model Context Protocol (MCP) decide which layer a given design question belongs to.

**Structure.** MCP has two layers. Conceptually, the data layer sits on the inside and the transport layer surrounds it as the outer layer.

**Inner layer: data.** The data layer is an exchange protocol based on JSON-RPC 2.0. It defines how messages between client and server are structured and what they mean. Capability and version discovery live here, along with the core primitives such as tools, resources, prompts and notifications. In the 2026-07-28 version of MCP, discovery happens through the `server/discover` request, which a client sends to learn which protocol versions a server supports, what capabilities it has, and its identity.

**Outer layer: transport.** The transport layer defines the mechanisms and channels that let clients and servers exchange data. Transport-specific connection establishment, message framing and authorization are its responsibilities.

**Sorting questions by layer.**

| Design question | Layer |
|---|---|
| Which protocol versions does this server support? | Data |
| What is the structure and meaning of this message? | Data |
| Does the server offer tools, resources or prompts? | Data |
| How is the connection established? | Transport |
| How are messages framed on the channel? | Transport |
| How is authorization handled? | Transport |

**Consequence.** Two placements are easy to confuse. Discovering a server's versions and capabilities is a data layer activity, even though it can look like part of connecting. Authorization is a transport layer matter and is not one of the data layer's primitives.